**Q: We're rolling Claude Code telemetry out company-wide. My understanding is that if we push it centrally, developers can't switch it off. Correct?**

That is what the Claude Code ROI guide (`claude_code_roi_full.md` in `anthropics/claude-code-monitoring-guide`) says. Its approach to organization deployment is managed settings: create a `managed-settings.json` file, then deploy it through your MDM solution or configuration management tool. In the guide's words, "Users can't disable telemetry, ensuring consistent data collection." For detailed deployment options, the guide points to the Claude Code deployment documentation at https://docs.anthropic.com/en/docs/claude-code/third-party-integrations.